A DoorDash engineer completed a massive code migration alone in three weeks, according to co-founder Andy Fang. He said the same migration would historically have taken four engineers over a quarter. Fang offered the case on Office Hours with Anthropic's Boris Cherny while describing results that followed DoorDash's adoption of Claude and his challenge to finish projects in 3 to 5x less time.